**Our pipeline runs Claude Code headless with `-p` in `bypassPermissions`, and we also have an Agent SDK app. With no human around, what decides a critical-path `rm`?**

Your own permission handler does, if you supply one. For a critical-path removal, an `rm` on a target Claude Code treats as critical, the default in `bypassPermissions` mode for a `-p` run or Agent SDK session is that your `--permission-prompt-tool` or `canUseTool` callback makes the decision.

If you have configured neither, or you run under `--permission-prompts none`, Claude Code denies the removal unless a `PermissionRequest` hook allows it. This describes `bypassPermissions` specifically. In `auto` mode, those same runs deny by default any such removal the classifier doesn't decide, in Claude Code v2.1.281 and later.